**Which GraphQL query starts a TRES Finance export**

Starting an export in TRES Finance means calling the right GraphQL query with export parameters. `transaction` serves LEDGER reports; `organizationBalance` serves ASSETS, BALANCE and HISTORICAL_BALANCE; `internalAccount` serves ACCOUNTS and GENERAL; `stakingYieldRecord` serves STAKING_DATA; `auditLog` serves AUDIT_LOG; and `loginHistoryExport` serves LOGIN_HISTORY. An uncertain query can be checked with `validate_query` before it is run through the MCP `execute` tool. The category that selects the query is the report's `entitiesType`, as mapped in the TRES Finance plugin's tres-report-create skill, which routes the BALANCE-typed Cost Basis Inventory through `transaction` instead.